Inside a Claude Messages API response, a `tool_use` content block records one tool call using four fields. `type` is the string `"tool_use"`, `id` identifies the call, `name` gives the tool being called, and `input` is an object with the values for it. This block calls `get_weather` with San Francisco as the city:

```json
{
  "type": "tool_use",
  "id": "toolu_01T1x1fJ34qAmk2tNTrN7Up6",
  "name": "get_weather",
  "input": { "city": "San Francisco" }
}
```